# Provenance in the policy-redraft skill

The `/regulatory-legal:policy-redraft` skill, part of the regulatory-legal plugin in Anthropic's claude-for-legal repository, drafts a proposed markup of a policy to close a gap between that policy and a regulation. Several of its instructions concern provenance, meaning a record of where each piece of legal content came from.

Provenance starts with the rule text, which the skill accepts in one of three forms. Output from the `policy-diff` skill arrives with the rule already extracted and tagged. A fetched regulation has its origin noted with a provenance tag. Text that the user pastes in is tagged `[user provided]`.

Rule text can be partial or ambiguous. For that case the skill directs Claude to the plugin's "no silent supplement" rule in CLAUDE.md. Claude is to offer the user four options and then wait: paste the full text, point at the primary source, run a web search whose results carry a verify tag, or stop.

Tags then travel into the draft. The four source tags from the diff are kept rather than stripped:

```
[Federal Register]
[web search — verify]
[model knowledge — verify]
[user provided]
```

An effective date, threshold, citation or requirement that rests on model knowledge or an unverified source gets `[verify]` inline in the redraft. A tag in the change summary alone is not enough.

The memo's reviewer note reports provenance to the attorney in five items. Sources says whether the CourtListener research connector verified the cites or, when it is not connected, that they come from training knowledge and need verifying before anyone relies on them. Read lists the policy sections reviewed and what was not read. Flagged for your judgment counts the items marked `[review]` inline. Currency states whether rule status was verified. The fifth item is Before relying.